**`run_prompt(prompt_inputs)`**

`run_prompt(prompt_inputs)` is the Python function that executes your prompt in the evaluation pipeline of Claude Academy's "Claude with Amazon Bedrock" course. It receives one test case's inputs and should return the model's response. The meal plan version interpolates the inputs into an f-string, adds the result as a user message and returns what `chat` gives back:

```python
def run_prompt(prompt_inputs):
    prompt = f"""
    What should this person eat?
    
    - Height: {prompt_inputs["height"]}
    - Weight: {prompt_inputs["weight"]}
    - Goal: {prompt_inputs["goal"]}
    - Dietary restrictions: {prompt_inputs["restrictions"]}
    """
    
    messages = []
    add_user_message(messages, prompt)
    return chat(messages)
```